"Did anyone think about pronunciation hints?" a curator asks after reading the scoring criteria for a museum audio-guide writer built on Claude. The developer had weighed that idea and dropped it, but the proposal showed only the survivors, so the curator could not tell.

When an eval for a Claude app uses a rubric, the list of criteria a judge grades outputs against, the proposal should show both the criteria included and those considered and left out, each with a line on why. For example:

- Included: names the artist and period given in the exhibit notes, because visitors rely on them.
- Left out: pronunciation hints, because the narrator adds them later.
- Left out: humor, because tone varies by gallery.

The curator can now pull an omitted criterion back in, instead of wondering whether it was ever considered.